"Delete API key" is the Claude Console option for revoking a Claude API key, and Anthropic recommends using it immediately when a key is suspected of being compromised. To reach it, log in to the Claude Console account, open the API keys page (platform.claude.com/settings/keys), click the menu shown as three horizontal dots next to the key in question, and select "Delete API key."